**One restart command for both credential renewals**

```bash
kubectl -n cma rollout restart deployment/cma-dispatcher
```

This command restarts the dispatcher, which polls the self-hosted Claude Managed Agents server and gives sessions their sandbox pods. It is the closing step of two procedures on Kubernetes. In the first, the server chart's `helm upgrade` has stored a new environment key in the Secret, and the restart makes the dispatcher read that key. In the second, you have just renewed the dispatcher's certificate, and the procedure ends with the same restart.